A contractor hired to remove stored API keys from a veterinary clinic's appointment-reminder writer wants a checklist before booking time with the client. What has to exist before short-lived tokens can replace the key for Claude API calls?

Workload Identity Federation has three prerequisites:

1. **The admin role** in the clinic's Anthropic organization. If the contractor doesn't hold it, someone who does must perform the setup.
2. **An OIDC-capable identity provider** with a reachable JWKS endpoint, the address where it publishes the public keys used to verify JWT signatures. For an air-gapped cluster, a JWKS document that can be pasted in serves instead.
3. **A workload that can get an identity token** from that provider, because this token is what gets exchanged for an Anthropic access token at runtime.

These requirements apply to workloads calling the Claude API directly.